A voice assistant for delivery drivers must start talking quickly, so its developer wants Claude Sonnet 5.5 to skip the reasoning it does before a reply. His draft request sets the thinking type to `"disabled"`.

On Claude Sonnet 5.5, the correct value for responding without up-front thinking is `between_tools`. With the Python SDK:

```python
client = anthropic.Anthropic()

response = client.messages.create(
    model="claude-sonnet-5-5",
    max_tokens=4096,
    messages=[{"role": "user", "content": "Read me my next stop."}],
    thinking={"type": "between_tools"},
    output_config={"effort": "low"},
)
```

This mode limits effort, the setting for how many tokens a response uses. It works at `low`, `medium` and `high`, but `xhigh` or `max` returns a 400 error. Effort also cannot change mid-conversation: a per-message `output_config.effort` at a different level returns a 400 error too. For either need, use adaptive thinking, which is the default on Claude Sonnet 5.5.